**Q: When a subscription stream closes, can my MCP client tell an intentional server shutdown from a dropped connection? I'd like to reconnect only in the second case.**

Yes, look for the response to your `subscriptions/listen` request. In the Model Context Protocol (MCP) specification version 2026-07-28, a server that ends a subscription itself SHOULD first send a completion result (`"resultType": "complete"`) with the same `id` as that request. Receiving it tells the client that the subscription closed cleanly. An abrupt transport drop carries no response, so a transport that closes without one indicates an unexpected disconnect. The client MAY treat that as a trigger to reconnect, which makes reconnecting optional.